# Design note: when Claude works without earlier reasoning

On Claude models with preserved thinking, such as Claude Opus 5.5 or Claude Sonnet 5.6, thinking blocks returned in the history let the model continue from its earlier reasoning. Four situations affect how much of that reasoning survives, and an agent's history layer should handle each deliberately.

**A fallback after a refusal.** When the requested model refuses and a fallback model takes the request, the fallback answers without the refusing model's thinking, because none of the permitted fallback models can read it. The gap is temporary. After the conversation returns to the model originally requested, that model reads its own blocks and the fallback's.

**A turn written by a non-Claude model.** Nothing is lost here. The other provider's turn is added at the end of the conversation as `text` and `tool_use` content, and the thinking Claude produced earlier stays valid.

**Leaving Claude Mythos Preview.** Only Claude Fable 5 and Claude Mythos 5 retain its reasoning. Those two also read each other, Claude Opus 5, and the group of Opus 4.8, Sonnet 5, Haiku 4.5 and earlier Opus, Sonnet and Haiku models, and nothing beyond that.

**Cleaning the history.** Here the application removes reasoning on purpose. Taking secrets, personal data or injected text out of the history has to be paired with deleting every thinking block that follows their first appearance. Claude continues without that reasoning. A related rule governs input: a file that the user wouldn't expect Claude to trust goes only in a `tool_result` block.

Model switches and deliberate removal differ in permanence. The API never changes your messages, so a switch loses reasoning for good only when your code deletes the blocks.